**Q: I've wired up webhooks before. I assume the `verify` option in the Zoom plugin's Express example is there to keep the raw body for signature checking?**

Correct. The Zoom webhook signature is computed over the raw request body, so the Express chaining example in the partner-built Zoom plugin (Anthropic's knowledge-work-plugins repository) saves that body while JSON is being parsed. It does so with the `verify` callback of `express.json`:

```js
const app = express();
app.use(express.json({
  verify: (req, _res, buf) => {
    req.rawBody = buf.toString('utf8');
  },
}));
```

The callback converts the buffer to a UTF-8 string and stores it as `req.rawBody`. The example's `verifySignature` function later places that string in the message it hashes, after `v0:` and the `x-zm-request-timestamp` header value.